**`openai/ui` in a tool's `_meta`: marking a global entry point**

The `openai/ui` key in an MCP tool's `_meta` marks the tool as a global entry point, which lets Claude list the remote connector's MCP App on the Artifacts page. On the server, add the key, set it to an object whose `entrypoints` list contains a `global` entry, and keep `ui.resourceUri` in `_meta` as well. In the server's `tools/list` result, a marked tool looks like this:

```json
{
  "name": "open_studio",
  "title": "Example Studio",
  "description": "Open Example Studio.",
  "inputSchema": { "type": "object" },
  "_meta": {
    "ui": { "resourceUri": "ui://example/home" },
    "openai/ui": { "entrypoints": [{ "type": "global" }] }
  }
}
```